**Q: How precise does `location` have to be in tabular-review?**

It has to be precise enough for someone to find the same words again. In the tabular-review skill of the corporate-legal plugin (Anthropic's claude-for-legal repository), `location` records where a cell's supporting quote lives in the reviewed document. The skill requires a section number, heading or page reference that the reviewer can navigate to. The test is whether the normalization pass, which checks the finished table after all documents are processed, can re-open the document and re-read the same span. A sub-agent must meet this requirement before it returns a cell with `state: answered`.